**claude.ai MCP connectors and the Claude Code allowlist**

Anyone authenticated to Claude Code through claude.ai gets the MCP connectors from claude.ai by default, and administrator-configured connectors are among them. An organization that doesn't want Claude Code to fetch these connectors has two options: the `disableClaudeAiConnectors` setting, or the environment variable shown below. One that keeps them must allow the host that carries connector traffic through its proxy and firewall, which is `mcp-proxy.anthropic.com`.

```bash
export ENABLE_CLAUDEAI_MCP_SERVERS=false
```